**Suggested fixes in the Claude Security plugin**

The Claude Security plugin for Claude Code leaves the application of fixes to the user. Anthropic's changelog entry of November 24, 2026, which announced beta triage, attack surface analysis and pull request review, states: "You review and apply any suggested patch or fix yourself." A patch or fix from the plugin is a suggestion for the user to examine and apply.